A ham radio hobbyist wants Claude's replies converted to Morse code word by word. His C# loop receives events from the Claude API, but he cannot find the actual characters on them and is not sure which events carry any.

Getting text out of a `RawMessageStreamEvent`, the event type that the Claude API C# SDK yields from `client.Messages.CreateStreaming(parameters)`, takes two checks in a row:

```csharp
if (streamEvent.TryPickContentBlockDelta(out var delta) &&
    delta.Delta.TryPickText(out var text))
{
    Console.Write(text.Text);
}
```

The first call picks out a content block delta event, meaning an increment to one block of the reply. The second, made on `delta.Delta`, picks the text delta inside it. The string is in `text.Text`, which he can pass to his Morse converter in place of `Console.Write`. For the complete reply, the SDK's final `Message` is used instead of joined deltas.